A market research firm generates long industry reports with Claude. Occasionally Claude writes half a report and then declines to continue, and the developer wants a different model to finish the job.

If the request enables Resumable Messages, a beta feature turned on with the header `resumption-2026-10-08`, another model might be able to take over the refused turn. The refusal can carry a resumption token for that handoff. This token replaces the fallback credit token, which a retry on another model would otherwise use, and it gives the same credit.

The firm's code may already follow the general rules for refusals and fallback. Once Resumable Messages is enabled, its own rules win wherever the two differ. That precedence holds at a `refusal` stop and also when the request uses server-side fallback.